An IT administrator keeps an inventory of everything his team has added to Claude, with a tool count beside each entry. For the clinical vocabulary connector he has tallied eleven names that share one of two prefixes, and he suspects he has missed some. The SNOMED CT Terminology connector, which gives Claude access to the SNOMED CT clinical terminology, has 15 tools. Seven begin with `snomed_` and four begin with `snowstorm_`, which accounts for his eleven. The remaining four use neither prefix:

```
fhir_metadata
list_terminologies
server_capabilities
server_health
```

Adding these brings his inventory to 15. He can also record that every tool in the connector is read-only and that SNOMED International builds and maintains it.